**`parse_sections_regex` in the Claude Cookbook**

`parse_sections_regex` is a Python function from the Claude Cookbook summarization guide that turns an XML-tagged summary from Claude into a dictionary. It finds every matching pair of opening and closing tags with `re.findall`, splits the content of each pair into lines, skips blank lines, and strips dashes and spaces from the ends of each item. The keys are tag names such as "parties involved".

```python
import re

def parse_sections_regex(text):
    pattern = r"<(.*?)>(.*?)</\1>"
    matches = re.findall(pattern, text, re.DOTALL)
    parsed_sections = {}
    for tag, content in matches:
        items = [item.strip("- ").strip() for item in content.strip().split("\n") if item.strip()]
        parsed_sections[tag] = items
    return parsed_sections
```